A terminal-minded developer prefers typing each step himself to following a guided conversation. He wants to fix one known error first and listen for new ones later.

The sentry-autofix quickstart in anthropics/claude-quickstarts, which fixes Sentry errors with Claude Managed Agents, can be set up by hand:

```bash
ant auth login
npm install
./agents/setup.sh
$EDITOR .env              # GITHUB_REPO_URL, GITHUB_TOKEN, SENTRY_CLIENT_SECRET
npm run fix -- SHOP-1A
npm run dev
```

Inside `./agents/setup.sh`, `ant apply` creates the agent, environment, and vault, and then `npm run sentry-login` stores the Sentry OAuth credential. He sets the three variables in `.env`. `npm run fix` followed by a Sentry short ID, such as `SHOP-1A`, fixes that one issue with no webhook needed. `npm run dev` is the alternative: it listens on `http://localhost:3000/webhooks/sentry` for new issues.